Seeing **Draining** next to a bucket in the Claude Console, a developer at a parking-reservation app marks "writes have stopped" as done. The label doesn't prove that.

For customer-owned storage in Enterprise Frontier Safeguards (EFS, in beta), a bucket's status becomes `draining` after the last workspace is detached. It can show early and carries no end date, so it isn't a signal to rely on.

The bucket's contents are the real evidence. For a Google Cloud bucket, the developer sends test requests with no sensitive data from each workspace that used it, then lists `slab/`, where Sealed Safety Data arrives:

```bash
gcloud storage ls --recursive --long gs://acme-claude-retention/8a3f2c1e-5b7d-4e9a-a1c6-2f4e8d0b7c35/safeguards-data/slab/
```

The path takes the team's own bucket name and Anthropic organization ID. The developer repeats the requests and the listing until no new objects arrive.